**Worked example: a document pipeline on Claude Managed Agents**

A team has a folder of documents and wants one verified table of extracted data. Claude Managed Agents (beta) handles this with a multiagent session, in which a lead agent delegates to specialists that each run in a separate thread.

Three roles divide the job:

1. **Extractor.** A fast agent, for example on Claude Haiku 5.5 (`claude-haiku-5-5`), produces one JSON file for every input document.
2. **Verifier.** A second specialist compares each JSON file with the document it came from.
3. **Lead.** The coordinator applies the corrections and saves the finished table in `/mnt/session/outputs/`.

With the Python SDK, the extractor and verifier are each built with a normal `client.beta.agents.create` call, supplying a name, description, model, system prompt and tools. The lead is created afterward, since its `multiagent` roster needs the two IDs.

Files carry the work between stages. All threads see the same container filesystem, but none sees another's conversation. The verifier therefore does not know what the lead told the extractor or where the JSON went. Each task the lead sends must state its input path and its output location: which document to read and where to write for the extractor, and both the JSON path and the original document's path for the verifier.

Descriptions help the lead brief correctly, because the coordinator chooses whom to spawn from each agent's name and description. A good `description` covers the agent's job, the inputs it expects and what comes back. A concurrency reviewer in a coding team shows the pattern: hand it the changed file paths and the invariants that must hold, and it returns findings with file:line evidence. The verifier's description should be equally explicit about needing both paths.